**Which ID goes in the URL when listing a telemetry destination's workspaces?**

*Workspace ID or something else?*

The destination's ID. In the Claude API, List Telemetry Destination Workspaces has a single path parameter, `destination_id`. It is a string that identifies the telemetry destination and has the form `tdst_...`. It sits between `telemetry_destinations` and `workspaces` in the path:

```
GET /v1/organizations/telemetry_destinations/{destination_id}/workspaces
```

Workspace IDs are what you get back: the example response shows a `workspace_id` on each entry in `data`. In a shell script you can keep the `tdst_...` value in a variable such as `$DESTINATION_ID` and write the path as `/v1/organizations/telemetry_destinations/$DESTINATION_ID/workspaces`.